**Q: I added a code execution caller to `allowed_callers` on the browser toolset so that sandbox scripts could drive the browser. Got `invalid_request_error`. Wrong syntax?**

No syntax will make it work. On a computer use or browser use toolset entry in the Claude Messages API, `allowed_callers` accepts only `["direct"]`. A code execution caller is rejected, so programmatic tool calling (calling tools from within the code execution sandbox) isn't available for these toolsets.

The entry has three optional fields: `configs`, `cache_control` and `allowed_callers`. This valid entry uses the first two:

```json
{
  "type": "browser_toolset_20260801",
  "configs": {
    "javascript_exec": { "enabled": true }
  },
  "cache_control": { "type": "ephemeral" }
}
```

Either remove `allowed_callers` or set it to `["direct"]`.